**The Compliance API's Security posture results call returned 404 for one org. That means nothing was found, so zero failed controls, right?**

No. A 404 `not_found_error` from `GET /v1/compliance/organizations/{organization_id}/security_posture` does not mean that the organization is free of failed controls. You received no results, so do not record the organization as clean. Do not retry the request at once either.

The body will not help you narrow down the reason. All 404 responses from this endpoint share one body, and a request to a path that does not exist returns that same body. Check the path you called, the `organization_id`, what your key covers, and whether Security posture is available to the organization.